**Decision guide: using ip-legal when you are not an attorney**

The cold-start-interview skill of the ip-legal plugin, in Anthropic's claude-for-legal repository, treats non-attorneys differently according to their situation.

**If you are a non-lawyer, with or without an attorney to consult:** you can use every feature. The skill explains once, not on each output, that results will read as research for attorney review rather than as verdicts. Expect a pause before any step with legal consequences, such as sending an assertion letter, filing a takedown, filing a mark or making a clearance call. At that point you are asked whether an attorney has reviewed it, and a short brief is prepared for that conversation.

**If you have no regular attorney access:** the skill recommends your professional regulator's referral service as the quickest route. That means the state bar in the US, the SRA or Bar Standards Board in England & Wales, and the Law Society in Scotland, Northern Ireland, Ireland, Canada or Australia. For IP referrals it names the ABA IP section and state IP law associations in the US and CIPA/ITMA in the UK. Small businesses are also pointed to local law school IP clinics.

**If you are a registered patent agent:** check whether the matter is "reasonably necessary and incident" to patent prosecution before the USPTO. The skill states that such client communications hold the federal patent agent-client privilege recognized in *In re Queen's University at Kingston*, and that trademark, copyright, open source, trade secret, contract and general advice work falls outside it. Substantive non-patent IP work also brings a UPL (unauthorized practice of law) risk, the skill warns, so it advises limiting that work to research notes for an attorney, not client advice.